`spawn_blocking` is the choice for slow tool or approval code that blocks in a Rust event loop for Claude Managed Agents (beta). It plays the role that `tokio::spawn` plays for other slow work: it takes the job out of the loop, so the loop continues to read the session's event stream through `stream.try_next()`.

```rust
// inside the event loop
spawn_blocking(move || {
    // blocking tool or approval code
});
```

Slow work that does not block goes to `tokio::spawn`.